**Only `fetch` may touch the pod's dispatcher credentials**

In a CMA SandboxTemplate used with SandboxClaims, `fetch` alone may mount the projected token volume or the CA, and it alone may set `CMA_DISPATCHER_URL`, `CMA_SA_TOKEN_FILE` or `CMA_CA_FILE`. The ban reaches init containers and holds whatever name the volume is given. A `worker` container must exist next to `fetch`, and `fetch` must mount the token volume. Secrets of type `kubernetes.io/service-account-token` are off limits to every container, `automountServiceAccountToken: false` is mandatory, and `shareProcessNamespace` cannot be true. The claim-path preflight of `cma-dispatcher` enforces these rules.